Suppose the text that Claude wants to replace appears three times in a file. Editing an ambiguous match risks unintended changes, so the application sends back a `tool_result` block with `"is_error": true` and a `content` string such as "Error: Found 3 matches for replacement text. Please provide more context to make a unique match." This is how to handle multiple matches for the `str_replace` command of the text editor tool, `str_replace_based_edit_tool`, which is the Claude API's client-side tool for viewing and editing files.